A partial last day can distort a comparison between this week's and last week's spend for Claude Enterprise members. The Usage and Cost Analytics API may report such a day, and its figures for recent days are still subject to change. Excluding the last day means sliding the whole 2-week window back by 1 day, which keeps two 7-day periods to compare. Do this by setting both `starting_at` and `ending_at` on the cost query 1 day earlier.